Halfway through each conversation, a plumbing-supply chat assistant dials down how hard the model works, once the customer moves from a tricky fitting question to small talk. It runs on Claude Sonnet 5.5 with `thinking: {type: "between_tools"}`, that model's thinking-off mode, and the Claude API rejects the dial-down:

```
messages.N: output_config.effort 'low' differs from the 'high' in effect before it; ...
```

A per-message effort change, meaning a different `output_config.effort` partway through the messages, returns a 400 while thinking is off. The rule holds for Claude Sonnet 5.5 with `between_tools`, and a per-message change on Claude Haiku 5.5 with thinking off is a 400 too, so moving to that model does not help. With thinking off, the assistant should pick a single effort level, `high` or below on both models, and keep it for the whole conversation.